A caterer, Lucien, showed Claude how he prepared one client's final bill last Tuesday. He worries that a reusable version would keep that client's name and total and be useless for the next wedding.

The `build-agent` skill in Anthropic's Small Business plugin names this risk: "A skill that hardcodes last Tuesday's specifics only works on last Tuesday." To avoid it, Claude is told to sort each part of the task into one of three categories:

- **Fixed:** the sequence, the sources, the output format and the rules.
- **Varies:** dates, names, amounts, which file and which customer.
- **Judgment:** the parts where the owner decides, which become approval gates, points where the skill stops to ask.

For Lucien, the order of steps and the bill's format are fixed, the client and amounts vary, and any call he makes personally becomes a gate.